**Q: Honest question from a quality manager. If a Claude for Manufacturing skill does its analysis correctly, why would the plugin need a whole extra rule about numbers?**

Because correct work can still be followed by a wrong summary. The plugin's `shared/computed-figures.md` file, in Anthropic's claude-plugins-official repository, describes the failure it exists to stop: the skill does the work correctly, then writes the summary from memory. Its examples are a summary saying "eleven maintenance records" where the data holds six, "3.1× the control limit" where the division gives 2.36, and "five orders" where the file has six, with the customer's own order being the one missed. Each figure is stated with total confidence, and the file notes that each is the first thing a quality manager or an estimator will check.